**Scoping exercise: one admin dashboard for three kinds of Claude customer**

A vendor plans a dashboard on the Claude Admin API, the interface for administering an organization in code. Its customers use Claude Enterprise, Claude Platform on AWS, or Claude Models on Google Cloud (Anthropic managed). Which panels can each one get?

**Usage and cost: all three.** The Usage and Cost Analytics API is in beta. Both clouds offer `/v1/organizations/analytics/usage` and `/v1/organizations/analytics/cost`, and Enterprise needs a key with the `read:analytics` scope. Google Cloud adds the legacy `/v1/organizations/usage_report/messages`.

**People: Enterprise.** With an Enterprise Admin API key from claude.ai, the core endpoints that apply are members, invites and organization info. Neither cloud lists members or invites.

**Workspaces: both clouds.** `/v1/organizations/workspaces` supports create, get, list, update and archive.

**Customer-managed encryption keys (CMEK): both clouds.** `/v1/organizations/external_keys` supports get, list, update and delete, plus register on AWS and create on Google Cloud. On AWS, attaching a key to a workspace validates it.

**Telemetry destinations: both clouds.** On Google Cloud, they send OpenTelemetry traces to an observability platform.

**One cloud only.** AWS has get and update on `/v1/organizations/compliance_settings` for the Compliance API setting. Google Cloud has `GET /v1/organizations/rate_limits` and `GET /v1/organizations/workspaces/{workspace_id}/rate_limits`.

**Enterprise-only.** Groups, custom-role reads, Claude Academy enrollments, the Spend Limits API and the Plugins API fall here. So do three beta offerings: the Claude Tag API, the project tag endpoints and the Claude Code Managed Settings API.

**IP allowlist.** These beta endpoints serve Enterprise and also Claude Console organizations.